**Q: Updating a single org API key in Go: is that a PATCH? And what do I get back?**

It is a POST. The Anthropic Go SDK's beta method `client.Beta.Organization.APIKeys.Update` sends POST /v1/organizations/api_keys/{api_key_id}. You pass it a context, the key's ID as a string, and an `anthropic.BetaOrganizationAPIKeyUpdateParams` value.

Reading the key uses the same path with GET. `client.Beta.Organization.APIKeys.Get` needs only the context and the key ID, with no params struct. Both methods return `(*anthropic.BetaAPIKey, error)`.

```go
// GET /v1/organizations/api_keys/{api_key_id}
key, err := client.Beta.Organization.APIKeys.Get(ctx, apiKeyID)

// POST /v1/organizations/api_keys/{api_key_id}
// body is an anthropic.BetaOrganizationAPIKeyUpdateParams
key, err = client.Beta.Organization.APIKeys.Update(ctx, apiKeyID, body)
```